**We use Claude through both AWS and Google Cloud. Where do the records of Anthropic staff viewing our content end up for each?**

That record is Access Transparency, and on both covered cloud offerings its events arrive in the Compliance API.

On Claude Platform on AWS, look for them in the Compliance API; they are not delivered to AWS CloudTrail. On Claude Models on Google Cloud (Anthropic managed), they are also in the Compliance API, and you read them with Google Cloud credentials.

Check which product you actually run before relying on this. Amazon Bedrock and Claude Models on Google Cloud (Google managed) are separate, partner-operated platforms that Access Transparency does not cover.